Repurposed content can carry its author's own insights even when the author did not draft its structure. The recommended order of work on Claude.ai is to have Claude produce the framework for each format first and to layer personal perspective onto it afterward. To spot which parts still need work, look at all the outputs together, which is what the content artifact, Claude's single display of every deliverable, makes easier.